A law librarian helping a trial team notices that one opinion cited in a draft can't be pulled up in full text. The citation looks plausible, and someone suggests marking it as fine.

The brief-section-drafter skill in Anthropic's claude-for-legal GitHub repository tells Claude what to report in that case: when the source text is unavailable, it says "could not check," and never "confirmed."

The skill's reasoning concerns false positives. A false positive here is a statement like "this cite is fine" made when the source couldn't be read. The skill treats that as worse than admitting "couldn't check this one." In the skill's coverage report at the end of a cite-check, citations that could not be retrieved are counted separately and marked "verify manually," so the librarian knows this opinion still needs to be found and read.